# Memo to a new teammate: the agent loop behind our computer use demo

You are inheriting a Messages API loop written for Claude Opus 5. It drives a computer, shows the user a running commentary, and ends by calling a reporting tool. Four parts change for Claude Fable 5.2 (`claude-fable-5-2`).

Start with the tool declaration. We run on the Claude API, where Claude Fable 5.2 answers `computer_20251124` with a 400 error, as it does on every platform but Amazon Bedrock. Declare `computer_toolset_20260801` and adapt the loop to that toolset.

Next comes the commentary panel. It prints `text` blocks between tool calls, which is how Claude Opus 5 (and Claude Opus 4.8) return that narration. Claude Fable 5.2 puts it in `thinking` blocks. Set `thinking.display` to `"updates"`, a beta value that returns progress updates while reasoning stays hidden, or to `"summarized"`, which returns both. Show only the blocks that have content.

Skipping empty blocks applies to the screen alone. When the loop sends tool results, every `thinking` block must accompany them unmodified, empty or not. Our code assembles `messages` by hand, so test it against `claude-fable-5-2` for edits to earlier turns, resolve each `prefix_binding_mismatch` entry, and from then on only append to the history.

Finally, the last step forces the reporting tool with `tool_choice` set to `tool`. Claude Fable 5.2 accepts neither `tool` nor `any`. Use `auto`, say plainly in the prompt that the reporting tool must be called, and mark the tool `strict: true`, or produce the report through JSON outputs. Anyone who reuses this loop in an organization with customer-managed encryption keys has neither strict tool use nor JSON outputs on Claude Fable 5.2. They keep `auto` and the instruction, and check the tool input in code.